**Connector usage per RBAC group, keyed like the spend-limits API**

To compare connector use across role-based access control groups in a Claude Enterprise organization, call the beta Get Connector Usage endpoint with the group dimension and a key that has `read:analytics`:

```
GET /v1/organizations/analytics/connectors?group_by[]=rbac_group_id
```

Rows come back tagged with an id beginning `rbac_group_`, spelled the same way as in the spend-limits API. That id lives in the `rbac_group_id` field, which is left off whenever the request did not group on that dimension.